`web_search` filters silently in Claude Managed Agents. When a result comes from a host outside the tool's domain list (`allowed_domains` or `blocked_domains` on its `configs` entry), the result is omitted and no error is raised. `web_fetch` takes the opposite approach and returns an error result to the agent for a URL outside its list. With `"allowed_domains": ["arxiv.org"]` on `web_search`, hits from other sites simply never appear.